**Who counts as a message sender in an async tools session?**

*I'm fairly new to Claude Managed Agents. I read that a message ends the agent's wait when async tools are on, and I'd like to know whether that only means text that my app sends.*

Your app is just one origin. In a Managed Agents session with async tools (beta, header `managed-agents-2026-04-01`), a message comes either from you or from inside the session. Messages from inside are of three kinds:

- a subagent's reply
- a follow-up from the primary thread
- the notice that a workflow run ended

For example, an agent that is waiting on its scripts can wake because a subagent replied, although your app sent nothing.